Every Monday, a nonprofit's grant coordinator opens a chat with an AI assistant and types out the same background: what the project is, when the report is due, which software the team uses. He is tired of repeating himself. Anthropic named this problem as its rationale for the Claude connectors directory, a catalog of tools that link to Claude, launched on July 14, 2025. Anthropic said that most AI interactions start with the user explaining everything, including project details, deadlines, and tools, over and over again. It compared this to "starting from scratch every time." Anthropic's answer was to connect Claude to the tools where that information already lives. The coordinator can browse those tools at claude.ai/directory and click "Connect" to authenticate.